**LLM judge for live traffic**

An LLM judge is a second model that scores each of Claude's answers against a rubric, a set of written rules. It sees only the input, Claude's answer and the rubric. Because it needs no expected answer, it can grade samples of live traffic, the real requests an app handles, which come without one. The judge needs checking too, so a person should read a few answers now and then.